**Q: Hi! I'm building a Windows app on the Zoom Meeting SDK and need to split people into breakout rooms. Where does that feature live, and what do I use to make the rooms?**

A: Breakout rooms belong to `IMeetingBOController`, a Level 2 controller under `IMeetingService`, with the getter `GetMeetingBOController()`. The Zoom plugin's singleton hierarchy guide, in Anthropic's knowledge-work-plugins repository, shows five Level 3 helpers beneath it: `IBOCreator`, `IBOAdmin`, `IBOAssistant`, `IBOAttendee` and `IBOData`. To create rooms, follow `IMeetingService` → `IMeetingBOController` → `IBOCreator`. Of the five helpers, only `IBOCreator` has a child, the Level 4 `IBatchCreateBOHelper`. The other four are leaves, so the tree ends there.